Historically, each new client and each added layer of complexity in fund administration has brought more manual work. One executive argued that Claude lets her business "start to break that link" by absorbing complexity into its workflows, and that AI agents could fundamentally change the economics of the field. The view, quoted by Anthropic on December 18, 2026, belongs to Jessica Zoob, who leads Morgan Stanley Fund Services as Chief Executive Officer.